Reading evaluations and viewing interactions are the two purposes served by a set of four Zoom classic OAuth scopes that have no associated APIs listed in the Zoom plugin's `classic-scopes.md`, kept in Anthropic's knowledge-work-plugins repository. Evaluations are read with `qm_evaluations:read` or `qm_evaluations:read:admin`, and interactions are viewed with `qm_interactions:read` or `qm_interactions:read:admin`. All four sit under the heading QualityManagement.